`issued_at` is the Python variable that anchors both expiry times after a Linked billing token refresh (Claude Platform OAuth, beta). It is captured just before the refresh request is sent, because expiry counts from the send time and not from when the response arrives. Adding `expires_in` from the response gives the access token's expiry, and adding `refresh_token_expires_in` gives the refresh token's.

```python
issued_at = int(time.time())
response = httpx2.post(TOKEN_URL, json=request, timeout=REQUEST_TIMEOUT)
body = response.json()
expires_at = issued_at + body["expires_in"]
refresh_expires_at = issued_at + body["refresh_token_expires_in"]
```

This snippet leaves out error handling. `TOKEN_URL` is `https://auth.claude.com/v1/oauth/token`.